**Q: I remember Claude Code retrying forever and then giving a vague 401 when my key helper broke. Is it still like that?**

Not since v2.1.208. Earlier versions used up the whole retry budget resending the request with a placeholder credential, then reported a generic `401` authentication error that hid the script failure. Now, when the command in your `apiKeyHelper` setting fails to return a key, Claude Code runs the script again and retries the request at most two more times. You therefore see the failure within three attempts, and it's reported as "Your apiKeyHelper script is failing" instead of a generic authentication error. If you still get the old behavior, check whether your version predates v2.1.208.